**I'm writing a maintenance tool for vaults on Claude Models on Google Cloud (Anthropic managed). It tests stored MCP OAuth credentials and archives the ones we've stopped using. Does `vaults.update` cover all that?**

It covers neither step. Checking a stored MCP OAuth credential needs `vaults.verify`. Archiving needs `vaults.archive`, a single Google Cloud IAM permission for both a whole vault and an individual credential:

```
POST /v1/vaults/{vault_id}/credentials/{credential_id}/mcp_oauth_validate   vaults.verify
POST /v1/vaults/{vault_id}/credentials/{credential_id}/archive              vaults.archive
POST /v1/vaults/{vault_id}/archive                                          vaults.archive
```

For credentials, `vaults.update` applies to creating, changing and deleting them. Run the tool under `roles/claude.user` (Claude User) or `roles/claude.admin` (Claude Admin), the only predefined roles that hold `vaults.verify` and `vaults.archive`. With `roles/claude.viewer` alone, these calls return HTTP 403.